A contractor forking the assistant-ui × Claude Managed Agents quickstart wants to add a route that takes a conversation identifier from the page, and wonders which validation to carry over. In the quickstart, every route that touches a Managed Agents session goes through `ownedSession()` in `lib/owned-session.ts`. It imposes five conditions: the ID must look like an ID, it must resolve, it must belong to this quickstart's agent, it must carry the metadata tag, and it must not be archived.

The file download route adds a second check, that the requested file belongs to that particular session.

These checks exist because the server's Anthropic credentials can see every session in the workspace, other agents' sessions included. The setup guide tells anyone who forks the project to keep both checks in the path of anything that takes an ID from a client.